# How far end-customer ZDR reaches on each Claude platform

Zero data retention (ZDR) attaches to a different unit on each platform that serves Claude. That unit decides how a company offering ZDR to its own customers ("end customers") arranges its traffic.

| Platform | Reach of ZDR |
| --- | --- |
| Claude Platform | A workspace |
| Claude Platform on AWS | A workspace |
| Claude Models on Google Cloud (Anthropic managed) | A workspace |
| Amazon Bedrock | A whole AWS account |
| Claude Models on Google Cloud (Google managed) | Can cover a whole Google Cloud project |
| Microsoft Foundry | Can cover the whole subscription |

Reach matters because requests to the models covered by a company's ZDR terms must fall into two groups. Requests from eligible end customers get ZDR, and requests from end customers who aren't eligible keep standard data retention. One way to divide them is a workspace for each group.

Accepting the terms can itself switch ZDR on broadly. For a company with Legacy ZDR, acceptance in Anthropic's Verification Portal opens ZDR access to the covered models in every workspace that lacks 30-day retention, across the organizations that serve its end customers. On Claude Models on Google Cloud (Google managed), acceptance can also give ZDR to an entire linked project. A company with Legacy ZDR therefore studies how to separate eligible traffic before anyone accepts.

Cloud platforms add one more condition. On any of them, the company talks to its Anthropic account team ahead of accepting, since the team might have to set up access. ZDR shouldn't be treated as active there until the team confirms it.